**Between never retrying and retrying at once**

An eval runner that gives up on the first 429 or 529 from the Claude API records failures the model did not cause, which may skew a comparison against a variant or an hour of the day. A runner that resends with no pause does more harm, because spend grows unseen and a single 429 can bring down the batch. Waiting a randomized interval between tries, up to a fixed number of tries, avoids both. This is jittered backoff with capped attempts.